The developer portal for the Claude plugin directory, at claude.ai/directory/manage, is open only to the people who can submit plugins. Its plugin submission form holds the **Validate** button, which runs every directory check against a repository and produces a report before anything is submitted. Someone who can't submit has to ask a person who can to run **Validate** for the plugin.